`diagnostics={"previous_message_id": prev_id}` is the argument that carries Claude API cache diagnostics through a conversation loop in the Anthropic Python SDK. `prev_id` begins as `None`, which opts in on turn one, and is replaced by each new response `id`, so every request is compared with the latest response. The system prompt stays constant.

```python
client = anthropic.Anthropic()
SYSTEM = "You are an AI assistant analyzing a large document. <document>...</document>"
messages = []
prev_id = None

for text in ["Summarize section 1.", "Now section 2."]:
    messages.append({"role": "user", "content": text})
    response = client.beta.messages.create(
        model="claude-opus-5-6",
        max_tokens=1024,
        cache_control={"type": "ephemeral"},
        system=SYSTEM,
        messages=messages,
        diagnostics={"previous_message_id": prev_id},
    )
    messages.append({"role": "assistant", "content": response.content})
    prev_id = response.id
```